**Writing a stream handler that accepts both input patterns**

A handler that assumes tool arguments always trickle in parameter by parameter will be wrong for some Claude API requests, and one that assumes a single delivery will be wrong for others. For example, adding a JSON output format to a request makes the complete call show up at the end, and the same is true when Inference hooks govern the request. Planning for both patterns is required when streaming tools marked `strict: true`, the setting known as strict tool use.